A retry loop in a comic-book cataloging app's admin panel has been hammering away for an hour, receiving 401 each time it asks for a flagged chat. The developer lengthens the backoff and hopes the problem passes.

Waiting is the wrong remedy here. When a Safety Cases API message read, which is a request to read a flagged message, returns 401, the credential is invalid, expired, or revoked. The fix is to get a new credential. His app runs on Claude Platform, where that credential is an access token for flagged messages. He should obtain a new token, send it with the request, and unset `ANTHROPIC_AUTH_TOKEN` if that environment variable still holds an old token. Retrying later is the advice for 429 and 503 errors, so his loop can treat 401 as a reason to stop and alert someone.